**Something else in the database won't let go**

An elevator-maintenance firm is upgrading its dispatch agents on Kubernetes. Helm is hanging, and the same line about waiting keeps scrolling past.

When the migration log of self-hosted Claude Managed Agents repeats `a migration still waits for {lock}` or `the database ended a migration's wait for {lock}`, another transaction is blocking the migration, which is the schema change that runs before servers start. The better option is to let that transaction complete, since ending it throws away its uncommitted work.

If it has to be ended, use the `pid` from the log line:

```sql
SELECT pg_terminate_backend(<pid>);
```

A line may carry no `pid`. In that case, find the waiting migration's row in `pg_stat_activity` and get the value from `pg_blocking_pids(pid)`. Run `helm upgrade` again once the migration's Job has finished or failed.